The 1-hour cache duration suits Claude API tasks in which Claude thinks at length. Prompt caching also has a 5-minute cache, and a task with long thinking can still be running when those five minutes are over. With the 1-hour duration, cache hits continue across tasks of that kind, so it is the option to select when long thinking is expected.